`principal_type` and `principal_id` describe the scope of three activity types in the Claude Compliance API feed (`GET /v1/compliance/activities`): `org_model_default_updated`, `org_model_low_agentic_mode_updated` and `org_model_router_updated`. The `principal_type` value is `"org"` when the change applies to the whole organization, `"rbac_role"` when it applies to a single role, or `"unspecified"`. The `principal_id` string is the ID of the organization or role that was affected.